**Mid-conversation system messages and the beta context features on Google Cloud**

Mid-conversation system messages are available without a beta label on Claude Models on Google Cloud (Anthropic managed), the Claude API that Anthropic operates and customers reach through a Google Cloud project. The related features below are offered in beta:

- Mid-conversation tool changes
- Turn-scoped system messages
- Context editing
- Threshold compaction
- On-demand compaction, with the tool runner compaction helper
- Message threads
- Resumable Messages

The **Availability** part of each feature's page tells you which models support it.